**Timeline: from prep to the end of the period in a `k12-lesson-plan-creation` math plan**

Anthropic's `k12-lesson-plan-creation` skill orders a math plan the way a teacher uses it. The minutes here come from the skill's sample arc, "Launch 8 → Explore 15 → Discuss 12 → Synthesize 5 → Exit 5".

**Prep, first read.** The teacher meets three sections: At a glance, Learning goal, and Vocabulary & anticipated challenges. Together with Lesson sequence and If you adapt this lesson, they make up the five sections used on both paths, IM-confirmed (Illustrative Mathematics) and not IM-confirmed.

**Minutes 0–8.** Launch opens the Lesson sequence.

**Minutes 8–23.** Explore follows.

**Minutes 23–35.** Discuss takes 12 minutes in this arc, above its floor of 10. If the request is for a short warm-up-style lesson, the other phases are cut and Discuss is not. Students use at least one named student-to-student talk move (Think-Pair-Share, Turn-and-Talk, partner compare, agree/disagree), and the plan supplies specific prompts instead of generic ones.

**Minutes 35–40.** Synthesize comes next.

**Minutes 40–45.** The exit ticket closes the sequence. It presents the structurally hardest of the cases enumerated for the standard, and a mid-difficulty substitute is not allowed. In K–2 it is a start-unknown or change-unknown problem. The case is named in `shared.exit_ticket.teacher` in `lesson.json`.

**Prep, second read.** After the exit ticket, the plan ends with "If you adapt this lesson". It lists the 2–3 parts on which the lesson depends, each named as a noun phrase and briefly justified. The central representation, meaning the visual or model that students work with, is among them, with one sentence on why it is there. The skill puts the rationale after the teaching path because a prepping teacher reads the arc first and the reasoning second.